**Security briefing: the CopilotKit finance assistant quickstart**

*Subject.* The finance assistant in `managed-agents/copilot-kit-ag-ui` of anthropics/claude-quickstarts is a chat app backed by a Claude Managed Agent, whose loop and container Anthropic hosts.

*Starting condition.* The chat endpoint has no auth. For that reason, setup provisions the agent for what the README calls "a small blast radius."

*Network.* The agent's container cannot make outbound connections. Its environment is set to `networking: limited`, and the `allowed_hosts` list is empty. Bash and files keep working, so the agent can still run calculations. An agent that has to reach specific APIs gets access when those hosts are added to `allowed_hosts` in `environments/financial-assistant.yaml`.

*Web tools.* The two web tools are treated differently. `web_fetch` is turned off, and the README gives two reasons: fetching arbitrary URLs is "the classic path for injected instructions to reach the model," and the tool has no domain allowlist. `web_search` remains enabled so that the agent can look up current rates and limits.

*Spending.* Once deployed, the runtime is still unauthenticated, and each message sent to it spends the owner's API credits. Before the app is shared, the README advises one of three measures:

- Set `ALLOWED_ORIGINS`, a server environment variable that holds a comma-separated list of CORS origins. Its default is to allow all origins.
- Keep the URL private.
- Put auth in front of the runtime.